`granular-scopes.md` is a reference file in the OAuth skill of the Zoom plugin, which sits under `partner-built/zoom-plugin` in Anthropic's knowledge-work-plugins GitHub repository. Its full path is `partner-built/zoom-plugin/skills/oauth/references/granular-scopes.md`. The file is a series of tables that pair each Zoom API endpoint with the granular OAuth scopes listed for it, grouped by product. Zoom Calendar, Zoom Clips and Zoom Commerce are among the products covered. The content comes from Zoom's developer documentation at developers.zoom.us/docs/integrations/oauth-scopes-granular/.